**What a Java conversion error message contains**

The error message for a failed conversion in the Claude Java SDK includes the JSON response itself. Conversion is the step in structured outputs where Claude's JSON response becomes an instance of your Java class, and the JSON is placed in the message to help with diagnosis. That convenience comes with a warning: when the response might contain sensitive information, either avoid logging it directly or redact the sensitive details from the error message.